**Setup needed before touching files from Rust?**

*Terse question. Before my first Claude Files API call in Rust, is there an opt-in step? I had it in my head that file handling required a beta header on each request.*

There is no such header to add. With the Anthropic Rust SDK you use the Files API without setting any beta header, and `client.files()` is the entry point for every file operation: `upload`, `download`, `list`, `retrieve_metadata` and `delete`. A first upload needs only this:

```rust
use anthropic::Upload;

let upload = Upload::from_path("report.pdf").await?.content_type("application/pdf");
let file = client.files().upload(upload).await?;
```

If your plan included code for attaching a beta header to these calls, you can drop it.